An Enterprise Admin API key manages a Claude Enterprise organization, the kind of organization for using Claude apps such as claude.ai. The key has scopes, and it manages the organization through the APIs that those scopes cover. Its counterpart for a Claude Console organization is a differently named key, the Console Admin API key.